**We subscribe to MCP task notifications, and a teammate insists we still need one last `tasks/get` to fetch the result. Who's right?**

The extra call isn't required. SEP-2663, the MCP Tasks Extension created 2026-04-27, puts the full task object inside each `notifications/tasks` notification, which gives a subscribed client the complete task state and the final result without calling `tasks/get`. Your teammate's approach is still legal: clients MAY go on polling alongside a subscription, they simply don't have to. Keep in mind that pushing notifications is optional for servers. Skipping polls makes sense for tasks whose IDs the server listed in its `notifications/subscriptions/acknowledged` notification after your `subscriptions/listen` request.